History is overwritten only once a summary is confirmed. A Python loop that summarizes its Claude conversation keeps the existing messages when the call brings no summary, and tries again after the following turn. On success, the returned content becomes the entire history:

```python
if summary.stop_reason == "compaction":
    history = [{"role": "assistant", "content": summary.content}]
```

The model, the `system` prompt and `betas=["compact-2026-09-04"]` are identical on regular turns and on the summarization call, all sent with `client.beta.messages.create`. The confirmation for on-demand compaction, a Claude API beta, is the stop reason `"compaction"`, tested before the block is read.